**Rate limits, outages, and unparseable OAuth error bodies**

Rate limiting, an outage at `auth.claude.com`, an unrecognized `grant_type`, or an overlong parameter can each produce a reply outside the usual error format in the Claude Platform OAuth beta. Code that calls the token endpoint or the PAR (pushed authorization request) endpoint can't assume the body parses as JSON. The test to apply is whether the response has a string `error`. If it has none, the HTTP status decides how to handle it.